Rosa prefers to run Claude in a terminal, with VS Code open beside it for her TypeScript project. She copies the editor's red-underlined errors into the terminal one at a time, and she would rather read Claude's edits in the editor.

Connecting the Claude Code CLI to the Claude Code VS Code extension addresses both wishes. When the two are connected, diffs open in the editor, and Claude can read VS Code's errors and warnings, so Rosa can stop pasting them.

With the extension installed, running `claude` in VS Code's integrated terminal connects automatically. From an external terminal, she runs `claude` in the folder that's open in VS Code, types `/ide`, and selects VS Code. Either route needs the standalone CLI, because the extension doesn't add the `claude` command to the terminal.